**Hiding the tip line under the Claude Code spinner**

While Claude is working, a short hint appears beneath the spinner in Claude Code, for example "Use /config to change your default permission mode (including Plan Mode)". Anyone who prefers not to see these hints can disable them with a single boolean key. Writing `"spinnerTipsEnabled": false` in `~/.claude/settings.json` does it. User settings are the lowest precedence level, so that value holds only where nothing above it sets `spinnerTipsEnabled` to `true`.